# Release briefing for operators of a Claude Desktop bootstrap server

This briefing is for teams running a third-party (3P) deployment of Claude Desktop in which a bootstrap server delivers configuration to devices. It covers two releases in date order.

## v1.30096.1 (2026-08-13)

Serving `inferenceBedrockBaseUrl` or `inferenceVertexBaseUrl` started to need consent from one group: users who had typed the bootstrap server URL into Settings or put it in a local config file. They were asked once to allow the endpoint before it took effect, through the prompt already used for `inferenceGatewayBaseUrl`. Deployments with the bootstrap URL set by device management, or with `trustBootstrapDelivery: true`, were unaffected.

The release also added `inferenceGatewayOidc.resource`, an optional subfield for identity providers that audience-restrict access tokens. When set, an RFC 8707 resource indicator accompanies both gateway sign-in and token refresh.

## v1.32352.0 (2026-08-17)

Consent became a single decision. Where the bootstrap URL was locally configured and not device-managed, the settings that need user approval applied all or nothing. None of them took effect before the user chose Allow, and Quit closed the app, with the question returning at the next launch.

Mistakes in a served configuration became less costly. An invalid connection value was reported by its field name while the organization's other settings stayed in force. An entry for a non-Anthropic model no longer invalidated the whole configuration: it was skipped with a warning.

## Suggested checks

Test with a device whose bootstrap URL is locally configured, since that device shows the prompts. Look for named-field reports and skipped-model warnings after each configuration change.